A consulting team keeps meeting notes in OneNote, and its members copy pages into Claude Desktop by hand, then look up colleagues' contact details in another window. Their administrator, who runs a third-party (3P) deployment, is midway through an update, with some laptops still on an older version.

Claude Desktop v19.9903.0 (2026-12-10) added OneNote, sharing links, and contact details in people search to the built-in Microsoft 365 connector in 3P deployments. Each works where the connector's `scope` setting allows it.

Timing matters here. The release said to add new permissions to `scope` only once every computer has this version. The administrator therefore finishes updating all laptops first, confirms that none remains on an older release, and only then adds the new permissions to `scope`.